To keep product listings uniform, Carlos writes the opening words of Claude's reply himself and lets the model continue from there. He recently turned on reasoning for his marketplace's listing generator, yet no reasoning appears in these responses.

Writing the start of the reply is called prefilling, and it conflicts with extended thinking (thinking type `"enabled"` with `budget_tokens`). Under extended thinking, the model thinks at the start of each assistant turn that isn't prefilled. On models that accept prefill, the Claude API serves a request that has a prefilled response with thinking off.

Carlos has to choose per request. Dropping the prefilled text brings back thinking at the start of the turn. Keeping it means that the listing is written without thinking. This applies to models with extended thinking, such as Claude Opus 4.5 and Claude Haiku 4.5, wherever prefill is accepted.